**What goes in the values file for a fresh install of the self-hosted Claude Managed Agents server chart? Also, our Postgres doesn't store passwords as SCRAM.**

For a new Kubernetes install (access through your Anthropic account team), save this as `cma-server-values.yaml` for the `cma-server` chart, substituting your registry, database address and release version:

```yaml
earlierNames: false   # a new install
release: 1.2.3
image:
  registry: us-docker.pkg.dev/my-project/cma
database:
  url: host=10.20.0.5 port=5432 user=cma_server dbname=cma_server sslmode=require require_auth=scram-sha-256
environments:
  - name: default
    namespace: cma
```

Because your database doesn't store passwords as SCRAM, leave `require_auth=scram-sha-256` out of `database.url`. The `image.registry` value is where you pushed the images you built. The `environments` entry names the `default` environment and the namespace `cma`, where the sandboxes run. Set `release` to your image tag version, which later upgrades require.